Only scaffolding and extension may differ from one group's worksheet to another's. The task count, the numbers and the level of thinking have to match what the teacher plan describes, and the exit ticket needs identical wording wherever it shows up. To confirm this, Claude rereads its Claude Docs and its artboards (one per printed sheet) against the content file `differentiation.json` and corrects any mismatch before giving the materials to the teacher. The `k12-lesson-differentiation` skill, included with Claude for Teachers, requires this step.